**Claude Console accounts and Claude Code fast mode billing**

Claude Console accounts pay for Claude Code fast mode per token, as part of the organization's overall API usage, and usage credits play no role. The organization must be a paid one. On the Console's free Evaluation plan, running `/fast` displays "Fast mode unavailable during evaluation. Please purchase credits." Buying credits in the Console billing settings clears that message. Fast mode is the high-speed configuration with higher per-token pricing than standard speed.